**Our gateway exposes models under made-up aliases. How do I tell Claude Desktop on 3P what's really behind one? I tried `sonnet-5` in `behavesAs`.**

You have the right attribute and the wrong value. In an `inferenceModels` entry, `behavesAs` names the Claude model behind an ID that the app can't identify, and the ID then receives that model's effort levels and limits. A family name lacking the `claude-` prefix, like `sonnet-5`, is ignored. Enter a Claude model ID, as with this placeholder alias:

```json
[{"name": "acme-default", "behavesAs": "claude-sonnet-5"}]
```

Region prefixes, dates and upper case are all accepted in the value. If it names a model that Claude Desktop does not know, the model picker ignores it. When `name` itself contains a Claude model name with its version, Claude Code uses that model instead.